A developer running a multi-turn conversation on Claude Haiku 4.5 does not have to delete the thinking from earlier assistant turns before sending the history back. The same is true for older Haiku models, for Opus models that precede Claude Opus 4.5, and for Sonnet models that precede Claude Sonnet 4.6. To leave more of the context window for conversation content, the Claude API strips previous thinking blocks automatically on these models.